Wei wrapped his recipe-search calls in `try`/`except` and assumed every failure would land there. Some failed searches slip past with no exception, and his cooking assistant treats them as ordinary results.

In the Python MCP (Model Context Protocol) SDK, 2.4.0 or higher, a tool call can fail in two ways. If the tool itself fails, `call_tool` returns normally, with `is_error` set on the result. If the call doesn't go through, for example because the server rejects it or the connection closes, `call_tool` raises an `MCPError`. Wei needs to handle both.

The Python client in the MCP client tutorial (2026-07-28 version) sends either kind to Claude as a failed `tool_result` block, so Claude can correct itself and try again. For a returned result it sets `"is_error": bool(result.is_error)`, and in its `except MCPError` branch it sets `"is_error": True`. An output-schema mismatch raises a different error, which ends the query.